**Runtime language selection**

Runtime language selection means that users of an application choose their language while it is running. With Claude, the application should insert the chosen value into the system prompt and should not count on Claude inferring the language from the user's message. In the Python SDK:

```python
client = anthropic.Anthropic()
language = "Hindi"  # chosen by the user

message = client.messages.create(
    model="claude-opus-5-6",
    max_tokens=1024,
    system=f"Always respond in {language}, regardless of the language the user writes in.",
    messages=[{"role": "user", "content": "How do I reset my password?"}],
)
```